A hobbyist programmer owned a domain with unlimited mailboxes. In May 2025 he considered writing a script to create dozens of Claude.ai accounts through his own invite link and send one message from each, to raise his odds of winning.

That plan would have cost him every entry in the Claude 4 Invite Sweepstakes, Anthropic's referral drawing open from May 22 to June 4, 2025. Any robotic, automatic, programmed or similar entry method voided all entries and resulted in disqualification, and so did entering more times than permitted. Doing the work by hand was no way around this, since using multiple email addresses, identities or devices to enter more times than allowed was also prohibited. The permitted route was to share his referral link with real, unique people who opened first-time Claude.ai accounts and messaged Claude, up to 100 entries per user.